Priya leads a team moving a billing service to a new language. Her written porting rules, her list of known gaps and her map of file dependencies have all been approved, and she wants to know what to run next before translating hundreds of files.

In Anthropic's Claude Code Migration Kit (GitHub repository anthropics/code-migration-kit-with-claude-code), the next move is `prompts/03-stress-test.md`, titled "Stress-test the rules." Despite the 03 in its filename, it belongs to Step 2 of the migration. Its place is after the rulebook, the inventory and the dependency map are signed off.

The prompt also lists prerequisites: RULEBOOK.md, the file holding the porting rules, and the inventory must both be committed. Priya confirms both commits exist and then pastes the prompt into Claude Code.